The words "no payroll connector" in a close summary mean that neither Gusto nor QuickBooks Payroll was connected, so the payroll cross-check (Step 5a) did not run. Payroll expense from the ledger still shows in the P&L, but nothing has verified it, and the workbook lacks its `Payroll` sheet. Receipts are handled differently: without the Desktop connector, the user is asked about each flagged expense individually. Both fallbacks are defined by month-end-prep, a skill in Anthropic's Small Business plugin.